# Troubleshooting: the `claude-runner` unit will not start again

**Applies to:** a Claude Code self-hosted runner on a Linux VM that uses the example `claude-runner.service` systemd unit with the self-hosted Agent Proxy (public beta).

**Symptom.** `systemctl start claude-runner` fails before the runner launches.

**Where to look.** The unit runs three steps ahead of the runner:

```ini
ExecStartPre=+/usr/sbin/nft list chain inet claude_runner runner
ExecStartPre=+/usr/bin/test -s /etc/claude/environment-secret
ExecStartPre=+/usr/bin/mkdir /var/lib/claude-runner-started
```

**The `mkdir` line fails.** A second start always stops here, because a runner is meant to start once, on a fresh VM, and the VM is replaced after the runner exits. Confirm too that `/var/lib/claude-runner-started` was kept out of the VM image. The secret stays out of the image as well.

**The `test` line fails.** The secret must be placed before the unit starts. First boot has a fixed order, run as root: hosts entry, secret, start.

```bash
echo '<proxy-ip> <proxy-host>' >> /etc/hosts
<secret-command> | install -D -m 600 -o claude -g claude /dev/stdin /etc/claude/environment-secret
systemctl start claude-runner
```

`<secret-command>` is whatever prints the secret from your secret manager.

**Retry or replace?**

| What happened | Action |
| :- | :- |
| The first start failed before any session ran | Fix the cause, remove `/var/lib/claude-runner-started`, and start the unit again |
| Anything else | Replace the VM |

**If a `/healthz` check drives VM replacement.** Two settings need attention. The source of the check belongs in the `<monitoring-range>` of the egress rule, the rule that restricts runner traffic. The first check also has to be delayed until the runner can register.